**Routing incoming Managed Agents events to handlers**

An event handler for Claude Managed Agents can dispatch on the text before the dot in each event's `type`, because received types are grouped by namespace. Text output and tool activity, such as `agent.message`, fall under `agent.*`. Status changes, usage snapshots and errors, such as `session.error`, fall under `session.*`. Inference boundaries like `span.model_request_end` belong to `span.*`. A workflow run's progress, for example `workflow_run.created`, belongs to `workflow_run.*`. A dispatcher that splits on the dot needs a separate case for live previews, since `event_start` and `event_delta` don't follow the `{domain}.{action}` convention.